**Decision guide: is Claude Max the right plan?**

Work through these questions in order to see whether the Claude Max plan fits or whether another option does.

**Are you choosing for an organization's team?** Look at the Team and Enterprise plans. Max is a paid plan for individual consumers. If the organization is an eligible nonprofit, Claude for Nonprofits offers discounted pricing on Team and Enterprise plans.

**Do you want to use Claude without paying?** The free version of Claude is open to anyone in a supported location. Go to claude.ai and sign up with an email address.

**Do you collaborate with Claude frequently and find the Pro plan's usage too small?** This is the person Max is designed for: an individual who needs more usage than Pro gives in order to work on a variety of tasks.

**Do you also want to use the Claude API?** Max includes monthly credits for the Claude API. The Ultra and Team plans include monthly API credits as well.

**Does the billing arrangement suit you?** A Max subscription bought on the web costs $100 per month. Monthly billing is currently the only option for Max, so someone who wants to pay annually cannot do so on this plan. The $100 figure applies to web subscriptions only, and the price on mobile may vary with the app platform. Anthropic can change prices and plans at its discretion.